The `reply_mode` setting holds a Claude Tag channel's reply mode, and Terraform treats its absence as "keep the current value." The Anthropic provider clears five settings when they are left out of a channel or workspace resource: `enabled`, `instructions`, `model`, `environment_id` and `guest_policy`. Reply mode isn't one of them. The Claude Tag API is in beta and serves Claude Enterprise organizations only.